The protocol deviation example text in the template of Anthropic's clinical-trial-protocol skill states that its practices are consistent with International Conference on Harmonisation Good Clinical Practice (ICH GCP), and it lists three parts of that guidance. They are 4.5 Compliance with Protocol (sections 4.5.1, 4.5.2 and 4.5.3), 5.1 Quality Assurance and Quality Control (section 5.1.1), and 5.20 Noncompliance (sections 5.20.1 and 5.20.2).